# Decision guide: which kinds of connector can put an MCP App on the Artifacts page

A global entry point is a mark on a connector's tool that lets Claude list the tool's MCP App on the **Artifacts** page (claude.ai/artifacts). People open the app there without asking Claude, and they can pin it to the sidebar. Whether a connector can offer this depends on where it runs and how the user installed it.

| Connector | Can its apps be listed? |
|---|---|
| Local server | No, the connector must be remote |
| Remote, with the Verified label in the directory | Yes |
| Remote, added as a custom connector | Yes |
| Installed from a Community listing | No |

A "yes" settles only the connector condition. The marked tool, the user's account and the organization each have conditions of their own.

**If your users install from a Community listing,** Claude keeps that connector's apps off both the **Artifacts** page and the sidebar. Pinned apps are hidden as well. These users reach your app by asking Claude for it in a conversation.

**If you test by adding your server by URL,** be careful about what the result proves. Suppose the same server also has a Community listing. The connector that you added by URL keeps its entry point, so you see the app. Anyone who installs the Community listing gets no entry point at all. A successful test on your own account therefore doesn't show that other people can see the app.

**If you want people who install from the directory to have entry points,** the connector needs the Verified label, so the step to plan for is moving from the Community listing to Verified.